A manufacturer's infrastructure engineer wrote automation that manages the tunnels for the company's MCP servers by calling `/v1/organizations/tunnels` on the Admin API. While extending it, she needs to know which address new code should target.

The feature is MCP tunnels, which is in research preview, and its management API moved on June 22, 2026. It now lives at `/v1/tunnels` on the Claude API. The new surface uses the `workspace:manage_tunnels` WIF scope and this beta header:

```
anthropic-beta: mcp-tunnels-2026-06-22
```

Updating the automation therefore covers three things: pointing calls at `/v1/tunnels`, sending the header, and using the `workspace:manage_tunnels` scope. Her existing scripts do not break at the moment of the move, because the previous Admin API surface stays available during a migration window. That window gives her time to switch the old calls over, and new code can start on `/v1/tunnels`.